A person named as the first Primary Owner of a new Claude for Government organization gets an account but receives no invitation, which leaves it to the tenant administrator to say where to sign in. This route suits only someone who doesn't already have an account in the tenant and whose address is on a verified domain of that tenant. The administrator takes it by entering the address in **Primary Owner email (optional)** while adding the organization.